An advisor pastes a holdings list in which one note begins with a minus sign, then asks for the draft trades as a spreadsheet and wonders whether the note will survive as plain words. The portfolio-rebalance-review skill in Anthropic's Claude for Financial Advisors plugin has a rule for its Excel export of the draft rebalance plan. Any cell whose text begins with `=`, `+`, `-` or `@` is written as a text cell and never as a formula. The rule is aimed at a security name or note taken from a pasted or uploaded holdings list. Claude can mark the cell as text in either of two ways: with a leading apostrophe, or with the writer's explicit string type.